Explicit user permission, granted through macOS security prompts, is required before Claude can touch a person's Messages or Contacts by way of one extension in the Claude marketplace. That extension relies on the automation features built into macOS to interact with the Messages app. It is called Read and Send iMessages, and it lets Claude send, read and manage messages on a Mac.